A backend developer pushes new request-signing policies to a sandboxed job that is already running, and nothing changes. On a colleague's job the same update worked on the following request.

The difference lies in how each job was started. Anthropic's Sandbox Runtime (srt) accepts live config updates through `--control-fd`, a descriptor that carries one complete JSON config per line. A change to `credentials.sigv4` sent this way takes effect on the next request, provided that srt started with a `credentials` block. The signing hook is installed only in that case. Once installed, it reads the policies per request rather than capturing them, which is why later updates reach it.

The colleague's starting config had a `credentials` block and the developer's did not, so his job has no hook to read the new policies. He needs to launch srt again with a `credentials` block in the config it starts with.